Before letting Claude handle customer call transcripts, a head of customer success has two questions. Whose name will appear on the tickets, and will the customer receive a recap that her team hasn't seen?

Claude Academy's example of Claude Tag covers both points. In that example, a call recorder posted a transcript that included @Claude in a project channel with Respond automatically on, and Claude replied without a person tagging it. The tickets were filed under Claude's name, and nothing was sent to the customer. In this workflow, Claude posts the decisions and action items in the transcript's thread, files tickets in the connected tracker, and publishes the notes as a page there. Her team should check the action items against the transcript and correct any owner or date in the thread before work begins.